To find the place where Claude runs a stream of related tasks as parallel threads, open claude.ai/code and scan the sidebar, or go to the desktop app's Code tab. Should neither show what you need, the entry may be tucked under the **More** menu or among the tabs in **Your library**. The item to look for is labeled **Projects**, and it opens Claude Code Projects, a public beta offered on five plans: Pro, Max, Ultra, Team, and Enterprise.